**Forum thread: "Which accounts does Anthropic need on my Google Cloud project?"**

*Question.* Our Google Cloud organization was created in late 2024. We're preparing a bucket for customer-owned storage in Enterprise Frontier Safeguards (EFS, in beta), which keeps a workspace's Sealed Safety Data in our own cloud account. Do we have to change a policy before applying Anthropic's setup file?

*Answer.* Probably, so check whether domain-restricted sharing is on. It's the default for organizations created on or after May 3, 2024, and it accepts IAM grants only to members of your own organization. The setup file grants access to Anthropic, so those accounts must be allowed first. Skip this and the apply stops with an error such as "One or more users named in the policy do not belong to a permitted customer."

There are eight accounts. In a policy, each address gets `serviceAccount:` in front:

```
serviceAccount:anthropic-efs-ingest@anthropic-storage-us.iam.gserviceaccount.com
serviceAccount:anthropic-efs-read@anthropic-storage-us.iam.gserviceaccount.com
serviceAccount:anthropic-efs-maintenance@anthropic-storage-us.iam.gserviceaccount.com
serviceAccount:anthropic-efs-media-erasure@anthropic-storage-us.iam.gserviceaccount.com
serviceAccount:anthropic-efs-verify@anthropic-storage-us.iam.gserviceaccount.com
serviceAccount:anthropic-efs-transcripts@anthropic-storage-us.iam.gserviceaccount.com
serviceAccount:anthropic-efs-review@anthropic-storage-us.iam.gserviceaccount.com
serviceAccount:service-123456789012@gs-project-accounts.iam.gserviceaccount.com
```

*Follow-up.* The last one doesn't look like Anthropic's.

*Answer.* It's yours. That line is your project's Cloud Storage service agent, the account that uses the bucket's key. Replace `123456789012` with your project's number.

*Follow-up.* Where do the lines go?

*Answer.* When `constraints/iam.managed.allowedPolicyMembers` applies to the bucket's project, put all eight there, since that constraint names single accounts. Change every constraint that applies to the project. `constraints/iam.allowedPolicyMemberDomains` takes only whole organizations and has to be handled differently.